**My session has a memory store and a GitHub repository attached. The API says `resources` aren't supported but won't tell me which one it dislikes. Which do I remove?**

Remove the repository. On a self-hosted environment in Claude Managed Agents (beta), this 400 error appears when the session includes a `file` or `github_repository` resource:

```text
Environment env_... is a self-hosted environment. `resources` are not supported with self-hosted environments.
```

The wording is broader than the rule. It refers to `resources` as a whole and never identifies the type that triggered it, so you have to inspect the request yourself. Your `memory_store` resource can stay, since it's the one type that self-hosted environments support. Check for any `file` entries too, because those produce the same message.